To forecast spending, the founder of a code-review startup ran Claude Fable 5.2 on a few short tasks with a bare-bones tool for starting helper agents. It almost never used the tool, and she is ready to budget nothing for helpers.

That prototype is a weak guide. How much Claude Fable 5.2 delegates to subagents (the helper agents it starts) depends on the harness, the tasks, and the effort level. In Anthropic's testing, it rarely started a subagent on short tasks with a minimal subagent tool, but it delegated readily in an agentic coding product whose prompts invite delegation. At higher effort levels such as `xhigh` and `max`, in an agentic coding product, it also used subagents to review its own work, which Claude Fable 5.1 didn't do on the same tasks.

Her forecast should come from her real prompts, tasks, and effort level.